**Briefing: Regulatory Monitoring for In-House Legal Teams**

The compliance-check skill in Anthropic's Legal Productivity Plugin covers what to watch, how to watch it and when to raise a development with senior people. It supports legal workflows and does not give legal advice.

**What to watch.** Five areas are named. Regulatory guidance means new or updated guidance from supervisory authorities such as the ICO, CNIL, FTC and state AGs. Enforcement actions are fines, orders and settlements that signal regulatory priorities. Legislative changes cover new privacy laws, amendments and implementing regulations. Industry standards include ISO 27001, SOC 2, NIST frameworks and sector-specific requirements. Cross-border transfer developments include adequacy decisions, data localization requirements and updates to SCCs, one of the mechanisms for transferring personal data internationally.

**How to watch.** The approach has five steps:
1. Subscribe to regulatory authority communications, such as newsletters, RSS feeds and official announcements.
2. Track relevant legal publications for analysis.
3. Review industry association updates for sector-specific guidance.
4. Maintain a regulatory calendar of known deadlines, effective dates and compliance milestones.
5. Brief the legal team on material developments that affect the organization's processing activities.

**When to escalate.** A development goes to senior counsel or leadership in any of five cases. A new regulation or guidance directly affects core business activities. An enforcement action in the organization's sector signals heightened scrutiny. An approaching compliance deadline requires organizational changes. A data transfer mechanism that the organization relies on is challenged or invalidated. A regulatory authority opens an inquiry or investigation involving the organization.